No cache reads on the second turn of a conversation, along with system text or tools rebuilt for every request, is a finding with a set answer in the `anthropics/commerce-agents` reference. Static text and tools are built once per process, each turn gets a context message, history is append-only, and three cache marks are placed. To see it in code, look at `commerce_common/prompt_assembly.py`, `build_dynamic_context` in the shopping or merchant role's `prompt.py`, and the byte test in `tests/test_role_registries.py`. The commerce-builder skill covering it is commerce-prompt-caching.